**Data storage in Claude artifacts**

Storage lets a Claude artifact keep data from one session to the next. An artifact is a piece of work Claude makes beside your conversation, such as a dashboard or a small interactive tool, and with stored data it can serve as a journal, a tracker, or a collaborative tool. Pro, Max, Ultra, Team, and Enterprise plans include artifact storage, on Claude on the web and in Claude Desktop. Free plan users can create artifacts in a chat but can't store data in them.